Someone reviewing many rounds of eval-driven changes to a Claude-powered app needs to spot quickly which ones made a real difference. For that reason, differences too small to separate from noise are hidden or shown in grey, while those that exceed it get a flag. Every row identifies a round, describes its change in one line, and shows train and test scores plus guardrail metrics with baseline ratios. This layout is the per-round table of the final `/claude-api hillclimb` report.